Students of an online sailing course chat with a Claude tutor over many turns. After one refusal, the automatic resend to a backup model fails with a 400 error. The developer has fixed a similar failure before by clearing a setting for the backup model, but this time the error reads `thread_fingerprint_mismatch`.

The resend comes from client-side fallback, the beta SDK middleware that retries refused requests on a list of models. The usual remedy for a 400 error on a retry is to edit the fallback entry: give the field that the error names another value, or `null` to remove it, because the fallback model might not accept the original settings.

`thread_fingerprint_mismatch` takes a different route. It is handled through client-side fallback's rules for message threads, so follow the message threads guidance in Anthropic's client-side fallback reference.